**A tutoring app that shows the approach before the solution**

For a math tutoring app built on the Claude API, a designer might want students to watch a summary of Claude's reasoning appear progressively and see the solution only after that. The app displays the summary text while it comes in and follows it with the final reply. This arrangement is known as streaming thinking summaries, and it relies on thinking, a stable feature supported on models such as `claude-sonnet-5-6`. Showing the summary costs the same as hiding it.